**Timeline of a hillclimb run on a customer support benchmark**

`/claude-api hillclimb` is a Claude Code command that iterates over cost and performance. It divides a supplied evaluation into a train set and a test set, proposes updates intended to cut cost without falling below baseline performance, studies the train cases that fail, and grades its final configuration on the held-out test set. Anthropic reported the following run in "Reducing cost and improving performance with Claude Platform" (September 2026).

- **Start.** The baseline was Opus 4.8 at its default effort, which was high. Effort is the setting for how hard Claude works.
- **First move.** The hillclimber tried Opus 5 at low effort and applied prompt-audit, removing mandatory tool-call rituals, scratchpad steps and contradictory rules. This cleared the baseline at 98.9% train accuracy and cost 2.6 cents per ticket.
- **Second move.** It stepped down to Sonnet 5 at low effort. Cost fell to 1 cent per ticket, but accuracy dropped to 88.9%.
- **Repair.** After reading the failing train tickets, Claude added routing rules and a refund-cap cross-reference to the prompt. Sonnet 5 returned to 98.9% at the same cost.
- **Final test.** On 14 held-out tickets that the search never saw, the final configuration scored 90.5% against 78.6% for the original setup, at about one fifth the cost.

The first move resembles Anthropic's advice to test stronger models at lower effort, since they can undercut a weaker model working at high effort. Its example was CursorBench 3.2, where Claude Fable 5.1 at low effort equaled Fable 5 at high effort for a third of the cost, through less work per task and prompt-cache reads at $0.25 rather than $1.00 per million tokens. At Fable 5's own prices the saving would still have been about 40%.